A consultancy builds a market-research agent in which a quick model gathers findings and a smarter one steers the investigation. One client reaches Claude through AWS, another through Google Cloud, and the consultancy itself calls Anthropic directly. The engineer needs to know whether one design can serve all three.

The advisor tool covers this pattern: a faster, lower-cost executor model consults a higher-intelligence advisor model mid-generation for a plan or course correction. It is available on three platforms, in beta on each:

- the Claude API
- Claude Platform on AWS
- Claude Models on Google Cloud (Anthropic managed)

On the Messages API, the engineer adds a tool of type `advisor_20260301` to `tools` and sends the beta header `advisor-tool-2026-03-01`. Supported models differ by platform, so a shared design should use models that all three list, for example Claude Sonnet 5.5 as executor and Claude Opus 5.5 as advisor.